**Q: I thought "Respond automatically" meant Claude Tag follows the channel permanently. Our deploy channel is very noisy. Will it keep up?**

It might not keep reading. **Respond automatically** is the `automatic` reply mode: Claude reads the Slack channel and replies when it can help, but it can stop reading on its own, in a busy channel as well as a quiet one. For a channel that Claude should keep following, store `always_awake` (**Always awake** in claude.ai):

```json
{"settings": {"reply_mode": {"type": "always_awake"}}}
```

Claude acts as it does under `automatic`, except that it doesn't stop reading the channel on its own. The mode might not be available in every channel, and the Claude Tag API is a beta for Claude Enterprise organizations only.